**I'm thinking I should try Claude's file creation on something simple before asking it for a full financial model. Does that match what Anthropic recommends?**

It does. Anthropic's advice for Claude's file creation feature, given in its September 9, 2025 announcement, is to begin with straightforward tasks such as data cleaning or simple reports. Complex projects like financial models come later, once you are comfortable with how Claude handles files. Financial models with scenario analysis are among the spreadsheets Anthropic says Claude can build, so the recommendation concerns the order in which to try things.